A developer of a recipe app is adding cookbook export and has written code to continue responses that get cut off. To test it quickly, he asks Claude for one short recipe with a small `max_tokens`. The response stops, but there is no token to send back, and he suspects that his code is broken.

The test may simply be too small. Resumable Messages, the Claude API beta enabled with the `resumption-2026-10-08` header, is intended for long responses, and a short response might not get a resumption token, the value that lets a later request continue a paused turn. A more representative test asks for something the size of a whole cookbook. His code should also check `stop_details.resumption` for the type `available` and a token before resuming, and handle a response that arrives without one.